**Q: We can't agree on one Claude Enterprise organization versus several. Could we pick one approach now and merge or split later?**

Changing course later is costly. How many organizations you run is called organization topology, and it's one of the four Claude Enterprise settings that are hard to undo. Merging organizations or splitting one apart after the fact means re-provisioning every affected member. The question belongs to Structure & Identity, the first of the five rollout decisions, which also covers the groups inside each organization. Since later decisions are scoped by this one, resolve the disagreement up front instead of counting on a reorganization afterward.